# Questions and answers: Record Heartbeat on Google Cloud (Anthropic managed)

**What is the call for?**
Record Heartbeat is a beta Managed Agents endpoint that maintains the lease on a work item in a self-hosted sandbox environment. The pre-built environment worker in the SDKs and CLI calls it automatically, so invoking it directly is not needed.

**How is the request addressed and authenticated?**
The host is `claude.googleapis.com`. The path names the project, the `global` location and the workspace, then continues after `/invoke` with the environment and work item. The bearer token comes from `gcloud`:

```bash
curl https://claude.googleapis.com/v1/projects/$ANTHROPIC_GOOGLE_CLOUD_PROJECT/locations/global/workspaces/$ANTHROPIC_GOOGLE_CLOUD_WORKSPACE_ID/invoke/v1/environments/$ENVIRONMENT_ID/work/$WORK_ID/heartbeat \
    -X POST \
    -H 'Content-Length: 0' \
    -H 'anthropic-version: 2026-10-21' \
    -H 'anthropic-beta: managed-agents-2026-04-01' \
    -H "Authorization: Bearer $(gcloud auth application-default print-access-token)"
```

**What comes back on success?**
The endpoint returns a `BetaSelfHostedWorkHeartbeatResponse` object. A 200 response has this shape, shown with placeholder values:

```json
{
  "last_heartbeat": "last_heartbeat",
  "lease_extended": true,
  "state": "queued",
  "ttl_seconds": 0,
  "type": "work_heartbeat"
}
```

Those are its five fields, and `type` has the value `"work_heartbeat"`.

**Which values can `state` take?**
It reports the work item's current state as `"queued"`, `"starting"`, `"active"`, `"stopping"` or `"stopped"`. Code that branches on this field should cover all five.

**Which error is specific to this endpoint?**
That is `heartbeat_precondition_failed`, sent with HTTP status 412. The code sits at `error.details.error_code` in the response body. It means that the query parameter `expected_last_heartbeat` does not match the stored heartbeat, and so another worker may hold the lease. The server does not make that comparison while the work item is `stopping` or `stopped`.

**Is 412 the only possible failure?**
No. Like any method, Record Heartbeat can also return the general HTTP errors.